Payroll exports at a garden center chain print every address in capitals, such as `JANE@EXAMPLE.COM`. The developer needs each person's Claude Enterprise (claude.ai) member ID, so he downloads the full roster, lowercases both sides and compares strings.

The Admin API does the matching itself. Its member list takes an `email` filter that ignores case and tolerates common variants of one address: `jane+hiring@example.com` matches `jane@example.com`. With the Python SDK, and `ANTHROPIC_API_KEY` set to an Enterprise Admin API key that has the `read:members` scope, the lookup is short:

```python
import anthropic

client = anthropic.Anthropic()

users = client.organization.users.list(email="jane@example.com")

for user in users:
    print(f"{user.id}: {user.email} ({user.role})")
```

The result is a list to iterate over, and `user.id` is the value that later calls, such as a role change or a removal, take as `user_id`.